**A fallback workspace that leaves existing headers alone (PHP)**

How can a PHP client for the Claude API supply a workspace ID to requests that lack one, without touching requests that already carry it? Wrap the assignment in a condition. The closure below runs on outgoing requests, sets `anthropic-workspace-id` only if it is missing, and continues the chain. The Claude API PHP SDK calls such a closure a middleware and accepts it in the `'middleware'` array of `requestOptions:`.

```php
use Anthropic\Client;
use Psr\Http\Message\RequestInterface;
use Psr\Http\Message\ResponseInterface;

$workspaceMiddleware = function (RequestInterface $request, callable $next): ResponseInterface {
    if (!$request->hasHeader('anthropic-workspace-id')) {
        $request = $request->withHeader('anthropic-workspace-id', 'wrkspc_...');
    }

    return $next($request);
};

$client = new Client(requestOptions: ['middleware' => [$workspaceMiddleware]]);
```